**Q: Our company restricts which models we can use in Claude Code. I assumed that if the default model was off-limits, it would just run anyway or pick something. Instead it quits as soon as I launch it. Is that a bug?**

No, the exit is intended. Claude Code's Default option resolves to a particular model and can step down to other models when that one is blocked. If your organization's managed settings (the policy your administrator deploys) block the model Default resolves to and every model it could step down to, there is nothing permitted left to run. A session that would start on the Default option then exits at startup rather than run a blocked model. The wording of the message depends on whether `deniedModels` or `availableModels` caused the block.